A PDF can be sent to the beta Claude Messages API as base64 `data` (`type: "base64"`, `media_type: "application/pdf"`) or by address (`type: "url"` with `url`). Plain text goes in `data` with `type: "text"` and `media_type: "text/plain"`. A file is referenced with `type: "file"` and `file_id`, and `type: "content"` takes a string or an array of text and image blocks in `content`. Each of these objects is a valid `source` for a content block of type `"document"`.

```json
{
  "type": "document",
  "source": {"type": "text", "media_type": "text/plain", "data": "The meeting is on Monday."}
}
```